**My understanding is that the two-seat minimum on Claude Team isn't unconditional, and depends on where and how you buy it. Correct?**

Yes. Anthropic's July 16, 2026 changelog entry states the scope of the two-seat minimum for new Claude Team plans in one sentence: "The new minimum applies when you buy a Team plan on claude.ai, in the locations where the Team plan is available." So there are two conditions. The purchase is made on claude.ai, and the buyer is in a location where the Team plan is offered. The change also concerns new Team plans, whose minimum was five seats before the announcement and is now two.